A volunteer who runs the website of a community choir has embedded the weekly rehearsal call. The meeting interface appears on the page, yet neither the singers nor the conductor get into the call.

For this symptom, the Zoom plugin for Claude offers a branch in the fast decision tree of its Meeting SDK Web 5-Minute Preflight Runbook: "UI loads but cannot join -> wrong role/ZAK/password field or invalid meeting data." The suspects are the values used to join or start the meeting.

The volunteer checks them in turn. The role may be wrong, and the runbook expects joining or starting to use role-appropriate credentials. The ZAK, needed in some cases for host start flows, may be wrong for the conductor. The password field may be wrong. Finally the meeting data may be invalid, so she verifies identifiers such as `meetingNumber`.